Someone on a code-review tool's team has heard about the Mythos models and proposes making one the default for all customers at launch. The tool reaches Claude through the company's Google Cloud project.

Claude Models on Google Cloud (Anthropic managed) does offer three of them, under the same IDs as the Claude API:

| Model | Model ID |
| :--- | :--- |
| Claude Mythos 5.2 | `claude-mythos-5-2` |
| Claude Mythos 5.1 | `claude-mythos-5-1` |
| Claude Mythos 5 | `claude-mythos-5` |

All three have limited availability, so the team should not assume it can call them. A request for a model that the team's Anthropic organization can't access returns a 404 `not_found_error`. The terms of limited availability are described at https://support.claude.com/articles/14604842, which the team should read before committing to a default.